A lawyer who has never written code would like an assistant to take the first look at incoming drafts, but assumes that building such a thing needs an engineer.

Anthropic's own marketing legal review offers a counterexample. Product counsel Molly Villagra, who has no engineering background, set up specific rules and instructions for Claude Tag in a dedicated Slack channel. Claude Tag is the product that brings Claude into chat tools like Slack and can draw on standing instructions it has been given.

For the people asking, the procedure is one step: to request legal review, Anthropic's marketers post a document link in that Slack channel. Claude Tag then examines the asset before counsel does. Anthropic described this arrangement in its August 28, 2026 post "How Anthropic employees use Claude Tag."